"Can't we just make it think less and use a smaller model?" asks the owner of a chess-coaching site whose game commentary comes from the Claude API. The developer has not yet touched caching or batching.

The owner is proposing tradeoffs, the levers that exchange cost for intelligence. Four belong to this group: budgets, effort, model choice and multi-model architectures. Each changes what the model can do, and overshooting on any of them costs quality, which here would mean weaker commentary. For that reason they go last.

The developer first works through the free wins, which cut spend while leaving quality intact: prompt caching, input-token hygiene, loop hygiene, output-token hygiene and batch processing. Lower effort or a different model comes under consideration afterwards, with an eval of the commentary in place, since a tradeoff needs an eval before it is applied.